**Q: Does Code Mode work if I've got agent teams switched on in Claude Code?**

Yes, as of Claude Code 2.1.326. That release added support for turning on Code Mode while agent teams are enabled. If you had already turned Code Mode on before updating, expect sessions that have teams on to start in Code Mode from then on. The same version also improved the permission checks inside Code Mode, so more sandboxed commands now ask for approval or are refused outright. And when Code Mode can't be turned on, the messages in 2.1.326 tell you what you can do about it.